**Enabling the Chatbot feature to get a Bot JID**

A Zoom app shows its Bot JID, the identifier of its Team Chat bot, under Bot Credentials once the Chatbot feature has been switched on. The toggle is found by opening Zoom Marketplace, selecting the app, and going to Features. When that feature is left disabled, the Zoom plugin's Team Chat troubleshooting guide (anthropics/knowledge-work-plugins on GitHub) says the symptom is "Bot JID not found".